The technical lead of a logistics startup has prepared a bucket and wants to use it with Anthropic's platform, but his requests are refused. He suspects a mistake in his script and rereads it twice.

The response is HTTP 400 with the code `grant_required`. In the Claude API's beta External Storage feature, which lets an organization register a bucket in its own cloud account, this code means Anthropic has not given its approval. The missing approval can be at one of three levels:

- the organization,
- the Workspace,
- the user profile, when the storage is bound to a user profile.

Since the approval comes from Anthropic, the remedy is to contact your Anthropic account team. The details object, `BetaGrantRequiredErrorDetails`, holds only `error_code: "grant_required"` and has no `field` naming part of the request.